# A conversation about gaps in the Activity Feed

Two engineers were reviewing Access Transparency events from the Compliance API Activity Feed against their organization's transparency log, a beta feature that appends each new event as a leaf of a signed Merkle tree.

**Priya:** Our oldest `anthropic_access` events have no `transparency_log_leaf_index`. Did we lose something?

**Tomas:** We enrolled before the transparency log was introduced, so those were recorded before our log existed. That is one of only two explanations for a missing index. The other is a period of not being enrolled, either before enrollment or between un-enrolling and re-enrolling.

**Priya:** Could a recent event slip out without one during an outage?

**Tomas:** That isn't expected. With the log created and enrollment active, the append happens first and the feed serves the event afterward. If a fault stops the feed from getting the index, it delays the event.

**Priya:** So a delayed event might be gone?

**Tomas:** No, it's already in the log. It shows up on the feed, with its index, after the fault is remediated.

**Priya:** Then any event with an index counts as committed.

**Tomas:** Not until we verify inclusion. The number is a pointer to a position. It gets assigned at append time and isn't even among the fields in the leaf.

**Priya:** What should actually page us?

**Tomas:** An event that does have an index, where we still can't fetch its inclusion proof long after a covering checkpoint should have been published. A checkpoint is the log's signed commitment to its entries, and a short wait for one is normal.